A technical writer on a docs team began each Claude Code session by pasting the same long instructions, even though her team had already defined an agent for editing documentation. Claude Code 2.0.59, released December 4, 2025, removed the need for that ritual. It added the `agent` setting, which configures the main thread, meaning the conversation she types into, with a specific agent's system prompt, tool restrictions and model. Pointing the setting at the documentation agent gave her main conversation that agent's instructions, its limits on tools and its model. The same release added the `--agent` CLI flag, which overrides the `agent` setting for the current session. On a day when she needed a different agent for a one-off code sample review, she could start Claude Code with `--agent` and leave her saved setting as it was.